To update a financial model after earnings, Claude needs to see the model, reach the earnings data, and work inside the workbook and the deck. Each need maps to one required setup step. Seeing the model comes from attaching the portfolio folder in Claude Cowork. Reaching the data comes from enabling the S&P Global connector. Editing cells and building slides depend on the Claude for Excel and PowerPoint add-in being installed.